Jonas runs a scheduled Claude Code job that needs an MCP server, which is slow to start. He wonders whether the first turn could begin before the server is ready, and whether he must add a delay of his own.

When `--mcp-config` is passed with `-p`, the non-interactive flag, Claude Code v2.1.221 or later waits for still-pending MCP servers before running the first turn. The wait lasts up to the `MCP_TIMEOUT` startup timeout, which is 30 seconds by default.

Two exceptions matter. A remote server with a cached tool list skips the wait and shows `pending` in `system/init`, the session metadata event in `stream-json` output. In a self-hosted environment, a shorter wait applies instead.

Jonas should confirm that his runner has v2.1.221 or later, then read each server's `status` in the `mcp_servers` array of `system/init`.